**Q: Nightly batch job, `max_tokens` of 200,000, moving from Claude Sonnet 4.6 to Claude Sonnet 5.6. I keep the extended output header and carry on, yes?**

No. Extended batch output isn't available for Claude Sonnet 5.6, and the `output-300k-2026-03-24` beta header doesn't raise the model's output limit. Lower `max_tokens` to 128,000 or less in your batch requests, and split longer output across several requests.

Watch how the failure shows up. The API still creates the batch, and each request over the limit gets an `errored` result, so at 200,000 the nightly submission would go through while those requests fail. The same change applies to batch code moving from Claude Sonnet 5.5, Claude Sonnet 5 or Claude Haiku 5.5.